# Release Briefing for Support Staff: Claude Desktop v4.29.0

Claude Desktop v4.29.0 came out on 2026-10-27 and bundled Claude Code 2.1.309. The v4.4212.0 release two days later, on 2026-10-29, carried that same Claude Code version. The table pairs likely reports with the v4.29.0 change behind each.

| Report | What v4.29.0 changed | Response |
|---|---|---|
| "A Cowork task I deleted is still listed, with an error." | A task or Dispatch chat whose deletion can't be completed is kept. Deleting a Dispatch chat also removes its earlier copies on the computer. | Try the deletion again. |
| "My task left Skip all approvals mode." | The mode began following the organization's Cowork setting instead of its Claude Code settings. If an admin turns it or Auto off, tasks in that mode drop lower at their next start or message. | Check the Cowork setting, and the device's own Claude Code managed settings, which still apply. |
| "My scheduled task can't fetch a page." | Outside Auto and Skip all approvals modes, web fetch needs a URL named in the instructions or found by search or an earlier fetch. | Add the URL to the task's instructions. |
| "My WSL or SSH Code session lost its base URL." | Of the `CLAUDE_*`, `ANTHROPIC_*` and `DISABLE_*` variables in the computer's environment, most settings, on/off values and numbers still pass. Most other text, such as a cloud provider's key or base URL, passes only if saved. | Save it under Environment variables. |

Ask about the deployment type first. The Skip all approvals change and the web fetch change did not apply to third-party deployments.